A `fallback` block is a content block in `response.content` that marks a switch point in the Claude API's server-side refusal fallback beta, which the `fallbacks` parameter enables so that another model re-runs a declined request. The response contains one such block per model that ran and declined in that turn. Within the block, `from.model` names the model that declined and `to.model` names the model that continued. TypeScript SDK code narrows on `type` to read them:

```typescript
for (const block of response.content) {
  if (block.type === "fallback") {
    console.log(`${block.from.model} declined; ${block.to.model} continued`);
  }
}
```